`sandbox.autoAllowBashIfSandboxed` is the Claude Code setting that lets sandboxed Bash commands run without permission prompts. As of Claude Code 2.1.325, sandboxed Bash commands follow the normal permission flow by default, so anyone who wants them to keep running unprompted has to set it:

```
sandbox.autoAllowBashIfSandboxed: true
```

Placement matters when managed settings are what turn the sandbox on. In that case the setting belongs in the highest-ranking managed source.